**Fixing an unexpectedly captured Option key in JetBrains IDEs on macOS**

A Mac user running Claude Code in a JetBrains IDE may find the Option key being captured when it shouldn't be. Two changes address this. One is clearing **Use Option as Meta key** in **Settings > Tools > Terminal**. The other is switching off a macOS-only Claude Code plugin option, which needs a terminal restart: **Enable using Option+Enter for multi-line prompts**, found at **Settings → Tools → Claude Code [Beta]**.